**Verifying event signatures in a Zoom RTMS deployment**

Event signature verification in a Zoom RTMS deployment depends on the Secret Token that Zoom Marketplace shows under Event Subscriptions. Whenever events are being validated, that token has to be set, according to the RTMS reference that ships with the partner-built Zoom plugin for Claude in anthropics/knowledge-work-plugins. Two `.env` key names are given for it, and either can hold the value: `ZOOM_SECRET_TOKEN` or `WEBHOOK_SECRET_TOKEN`.